**Worked example: one invoice-chase run with QuickBooks, Stripe, PayPal and Gmail**

Suppose an owner using Anthropic's Small Business plugin has connected QuickBooks, Stripe, PayPal and Gmail, and asks on a Monday who owes them money. This hypothetical run applies the rules that the plugin's invoice-chase skill gives Claude.

**Collecting.** Claude pulls invoices from all the connected sources. One invoice turns up in both QuickBooks and Stripe, which is expected, since a ledger and a processor can hold the same invoice. The two records agree on customer, amount and date, so they count as one, and the QuickBooks version is kept because the ledger is what the owner's books say.

**Checking for recent payments.** Before any drafting, Claude looks at settlements in each connected processor; the skill's list is PayPal, Stripe, Square and Shopify. Stripe is checked over 14 days. PayPal is queried over 7 days, since wider windows trigger its 429 errors, and a rate-limit retry narrows that to 3 days. Stripe shows that one customer paid on Friday, so that invoice is flagged "possibly paid — verify" and gets no draft. The skill ranks a reminder to someone who has just paid as its single most damaging failure. The summary notes that PayPal ran on the short window.

**Routing.** The remaining reminders go by origin. An invoice that originated in PayPal sends directly through PayPal, with approval. A Stripe invoice uses Stripe's own reminder, also with approval. The rest are queued as real drafts in the owner's Gmail mailbox, where the owner already works and the thread history stays intact. Had no mail connector been available, they would have come back as copy formatted to paste.